# Worked Example: Counting the Tool Calls When Claude Code Adds a Test

**The request.** In an example from the Claude Academy course "Claude with Amazon Bedrock", a user asked Claude Code to add a test covering a corner case of `document_path_to_markdown`.

**The calls.** Claude Code, which works as an agent by calling tools, completed the job with four tool calls:

| What the call did | Number of calls |
|---|---|
| Read an existing file | 2 |
| Update a file | 1 |
| Run tests | 1 |

**Sorting the calls by effect.** Ask of each call whether it changed anything. Only one did: the file update. The remaining three gathered information from the environment and modified nothing.

**The pattern.** This three-to-one split illustrates "observe first, then act". The agent uses tools to understand its surroundings, here the existing codebase, before it makes a change. The same habit shows up consistently in Computer Use, the agent in which Claude operates an interface through tool calls.

**Where the knowledge came from.** Claude Code learned about the project by reading files with its tools. That is how both Claude Code and Computer Use obtain context: directly through tool interactions, and not by leaning on a detailed prompt or on a RAG (retrieval-augmented generation) process that supplies material to the model.

**When the work ends.** Both agents use tools extensively and run them in a loop. The loop continues until the success criteria for the task are met or an error occurs.